**Q: Our ERP has every vendor in it and Microsoft 365 is hooked up too. Doesn't that mean Claude for Manufacturing onboarding skips the supplier list and our templates?**

No, neither one is skipped. During document intake, the plugin's `onboarding` skill always asks for the approved supplier list, because the ERP holds vendors but does not record which of them are approved for what. Documents stored in Microsoft 365 are never skipped either. That connector can read documents, but it does not know which one is the template, so you still hand over the files yourself. Other lines do get skipped when a connector covers them, such as the part master / routing export when NetSuite is live.